A technical writer has been asked to hand Claude the company's proposal-writing method. His first draft pastes in the whole forty-page handbook, and he wonders how long the main instructions are supposed to be.

He is building a custom skill, a package that teaches Claude an organization's workflows and standards. Its central file is SKILL.md, which should be comprehensive yet concise. The directory structure recommended in the Claude Cookbook keeps SKILL.md under 5,000 tokens, a budget counted in tokens rather than words or pages.

To fit, he keeps the method itself in SKILL.md, covering each step without padding. Longer background belongs in a `REFERENCE.md` file for additional documentation, and templates belong in an `assets/` folder, both inside the same skill directory.